**Two doubts about my boto3 STS call for Claude: is `Audience` a string, and where's the JWT in the response?**

*I wrote `Audience="https://api.anthropic.com"` and I'm unsure which key to return.*

Wrap the audience in a list. The token itself is in the response's `WebIdentityToken` field. This Python function fetches an STS identity token for Claude API Workload Identity Federation:

```python
import boto3


def get_sts_web_identity_token() -> str:
    sts = boto3.client("sts", region_name="us-east-1")
    resp = sts.get_web_identity_token(
        Audience=["https://api.anthropic.com"],
        SigningAlgorithm="RS256",
        DurationSeconds=300,
    )
    return resp["WebIdentityToken"]
```

It requests an RS256-signed token with a duration of 300 seconds. Keep the `region_name`, since `GetWebIdentityToken` is available only on regional STS endpoints. The function can go straight to the Anthropic SDK's `identity_token_provider`.